**`tool_removal` block versus deleting a definition**

A `tool_removal` block withdraws a custom tool so that Claude stops calling it, while the definition stays in `tools`. It belongs to mid-conversation tool changes, which are in beta. The block matters for async tools on the Claude Messages API, where a call is first answered with `status: "running"` and completed later, because deleting such a tool's definition returns a 400 error. Not every model has mid-conversation tool changes. On a model without them, keep the definition and give each further call a `failed` result saying that the tool is no longer available.